Every week a change manager at a hotel chain divides active Claude users by seats in a spreadsheet to show executives how the rollout is going.

The Claude API's Get Activity Summaries endpoint (`GET /v1/organizations/analytics/summaries`) already returns those figures as adoption rates, the percentage of assigned seats with activity. DAU, WAU and MAU stand for daily, weekly and monthly active users:

- `daily_adoption_rate` is `DAU / assigned_seat_count * 100`
- `weekly_adoption_rate` is `WAU / assigned_seat_count * 100`, over the 7-day rolling window
- `monthly_adoption_rate` is `MAU / assigned_seat_count * 100`, over the 30-day rolling window

With 200 assigned seats and 50 daily active users, for example, the daily rate is 25. All three rates are null when the response is scoped to an RBAC (role-based access control) group. A Claude Enterprise plan and an API key with the `read:analytics` scope are required.